**Q: The "I built an entire music tech company with Claude" session mentions some music industry award, right?**

No, the award it mentions is a hackathon prize. The description of the Code with Claude session "I built an entire music tech company with Claude" closes with the words "Hackathon Creative Exploration prize." That line follows the rest of the summary, which covers a music tech company from Estonia with zero employees, the products it is shipping (a macOS gesture-to-MIDI app, Eurorack modules, a remote synthesiser platform and a collaborative music machine) and its use of Claude across C++, Swift, Elixir, PCB design and go-to-market work. Creative Exploration is the name given for the prize.